**Design note: risky changes to a Linked billing app**

Linked billing is a Claude Platform OAuth beta feature on the Claude API. Customers link their Claude organization to your OAuth app and pay for the Claude usage in your product. Several Claude Console actions can interrupt billing or can't be reversed, so this note lists them for anyone with the Admin role.

Two terms are used below. The operator service account is the non-human account that bills linked customers. The default workspace (`connection_token_workspace_id`) is the single workspace of your organization where requests made with a customer's own access token run. A new app must have one even if it never uses such tokens.

| Action | Effect | 
| --- | --- |
| Change the operator service account after customers link | Customers' OAuth tokens stop billing |
| Archive the operator service account after customers link | All billing as your app stops |
| Archive the default workspace after a customer links | Every OAuth token that runs in it is revoked, with no undo |
| Remove the deprecated scope `org:billing_attribution` | The removal is permanent |

The two operator rows differ in reach. Swapping in another account affects billing through customers' tokens, while an archive halts billing by any route.

The workspace row matters during routine cleanup. Before archiving a workspace, open the app's **Client authentication** tab and confirm that it isn't the app's default workspace. Once a customer is linked, that workspace should stay unarchived.

The scope row applies only when the **Permissions** tab lists `org:billing_attribution`. The scope given to an app created with **Bill and link to organizations** selected is `billing:attribution`. If the deprecated one also appears, treat its removal as a one-way step.